**The `terraform/` reference for Claude apps gateway on Google Cloud**

`terraform/`, found under `examples/gateway/gcp` in the `anthropics/claude-code` GitHub repository, expresses the Cloud Run deployment of Claude apps gateway as infrastructure-as-code. It is meant for a greenfield deploy, one that starts from nothing, and it runs in three stages:

1. A targeted apply creates the Artifact Registry repo.
2. You build the gateway image and push it.
3. A full apply completes the deployment.

Treat it as a working example to review and adapt; it is not a supported production artifact.